Genealogy research means dozens of archive lookups in one sitting. The TypeScript developer of a family-history assistant wants Claude's text to appear as it is generated, and wants the ever-longer conversation compacted without writing that logic herself. She suspects that the SDK's automatic tool loop rules out one or the other.

The tool runner (beta) supports both streaming and compaction. For server-side compaction, she enables the beta `compact-2026-01-12` and adds a `compact_20260112` edit in `context_management`. The two identifiers differ in punctuation: hyphens in the beta name, an underscore in the edit.

If she would rather choose the moment, `compactBeforeNextTurn()` in `@anthropic-ai/sdk` 0.127.0 and later does that, under the beta `compact-2026-09-04` instead. The runner's old client-side compaction option is gone from the TypeScript releases that send API version `2026-10-21`.